A systems administrator at a manufacturer has been told to get Zoom call-quality data flowing by the end of the quarter and wants the order of work. The QSS monitoring use case in the partner-built Zoom plugin for Claude lays out three steps for Zoom QSS (Quality of Service Subscription).

First, enable QSS by contacting Zoom sales to add it to the account. Second, configure webhooks by subscribing to QSS events in the app's Event Subscriptions. Third, handle the events at the webhook endpoint. The plugin's example handler picks out QSS events by the prefix of their name:

```javascript
app.post('/webhook', (req, res) => {
  const { event, payload } = req.body;
  if (event.startsWith('qss.')) {
    // Process QSS data
  }
  res.status(200).send();
});
```

The first step goes through Zoom sales, so the administrator starts there.